The milestone table in deal-tracker, a skill of Anthropic's investment-banking plugin (anthropics/financial-services), has 18 rows in this order: engagement letter signed, CIM / teaser drafted, buyer list approved, teaser distributed, NDA execution, CIM distributed, IOI deadline, IOIs received / reviewed, shortlist selected, management meetings, data room opened, final bid deadline, bids received / reviewed, exclusivity granted, confirmatory diligence, purchase agreement signed, regulatory approval, and close. CIM means Confidential Information Memorandum, NDA means non-disclosure agreement, and IOI means indication of interest.